`/product-legal:customize`, a skill of the product-legal plugin in Anthropic's claude-for-legal repository, lists risk calibration and marketing claims among the editable parts of a product counsel profile. Risk calibration states what counts as "P0 blocker", "needs a real look" and "fine" at the user's own company, with examples that anchor the labels. The marketing claims part records posture on puffery versus substantiated claims, comparative claims framing, superlatives and house rules for AI-feature claims.